**Glossary: four terms behind a Claude bash tool session**

An application that offers Claude the bash tool (`bash_20250124`) runs the requested commands itself. These terms describe the shell in Anthropic's minimal Python example, a class named `BashSession` with an `execute_command` method.

**Persistent session.** One long-lived bash process that receives every command. Because the process survives between calls, its state does too:

```python
bash_session = BashSession()
print(bash_session.execute_command("cd /tmp && pwd"))
print(bash_session.execute_command("pwd"))  # still /tmp
```

Multistep tasks depend on this. Claude can request a package install, then a command that writes a script, then a command that runs that script, and the file from the second call is present for the third.

**Sentinel.** A marker line showing where a command's output stops. Waiting for end-of-file doesn't work, since a pipe to a live process never reports it. The session follows each command with an `echo` of a fresh marker and collects lines until one contains it:

```python
sentinel = f"__CLAUDE_BASH_DONE_{uuid.uuid4().hex}__"
self.process.stdin.write(f"{command}\necho {sentinel}\n")
```

The `uuid.uuid4().hex` suffix makes the marker different on every call.

**Interleaved output.** A single stream holding both normal output and errors, in order. The example gets it by giving `subprocess.Popen` the argument `stderr=subprocess.STDOUT`, so an error message sits in the returned text at the point where it occurred.

**Process group.** The unit a timeout kills. Passing `start_new_session=True` to `subprocess.Popen` gives the shell a group of its own, which lets a timeout reach every child. The minimal example sets this up but contains no timeout. A complete implementation must add one that, on a hang, kills the shell and everything it started and then restarts the session.